An engineering manager is drawing up a shortlist of add-ons for her team's Claude Code setup. Before she recommends the one that would connect to their issue tracker, she wants some idea of how widely it has been taken up. The Linear plugin's listing in the Claude plugin marketplace displays an install count, and it showed 48,038 installs. The listing, at claude.com/marketplace/plugins/linear, also offers a "View source" entry for the plugin's source. She can note that figure next to a description of what the plugin does: it connects Claude Code to Linear so that users can create issues, manage projects, update statuses and search across workspaces from the terminal.